**`OTEL_EXPORTER_OTLP_ENDPOINT` in the claude-cookbooks Kubernetes tier**

`OTEL_EXPORTER_OTLP_ENDPOINT` marks the limit of observability in the Kubernetes (pod-per-session) hosting tier for the Claude Agent SDK in Anthropic's claude-cookbooks repository. The tier offers what that setting gives for free and nothing further. Its README lists this under "What this doesn't give you", alongside other gaps such as durable session storage and gateway autoscaling.